**An unknown-option error when launching Claude Code in restricted mode**

If `claude` rejects your attempt to start a restricted session with an unknown-option error, check the installed version. Claude Code builds older than v2.1.248 do not recognize the option at all, so they turn down the flag rather than start the session in restricted mode. The option in question is `--restricted`, which needs Claude Code v2.1.248 or newer.